**Setting up a Claude Tag routine**

Creating a routine, a task that Claude repeats on a schedule in Claude Tag, takes one message to @Claude. That message should state:

- what Claude should read
- what to look for
- what to post
- when to run, with day and time
- the format of the post
- what to do when there is nothing to report

Claude then runs the work on that schedule and posts the results in the channel.